`vault_credential.archived` and `vault_credential.deleted` fire in Claude Managed Agents webhooks (beta) when a credential is acted on directly and also when its vault is. Archiving a vault emits `vault.archived` and one `vault_credential.archived` for each credential inside; deleting it emits `vault.deleted` and one `vault_credential.deleted` for each. A related event, `vault_credential.refresh_failed`, reports an `mcp_oauth` credential that cannot be refreshed because of an invalid refresh token or an irrecoverable error from the OAuth server.